**Q: My service lets the Google Cloud Claude client work out the GCP project from credentials. A bad setup only blows up when the first real request comes in. Can I catch it at startup?**

Await `client.ready`. The `AnthropicGoogleCloud` client in the TypeScript package `@anthropic-ai/google-cloud-sdk` resolves the project lazily from your Google credentials when there is no `project` option, no `ANTHROPIC_GOOGLE_CLOUD_PROJECT` variable and no `baseURL`. In that situation, awaiting `ready` fails fast on misconfiguration so you don't have to wait for the first request to find out.

```ts
import { AnthropicGoogleCloud } from '@anthropic-ai/google-cloud-sdk';

const client = new AnthropicGoogleCloud({
  workspaceId: 'wrkspc_...',
});

await client.ready;
```

Put the `await` in your startup code, before the service begins taking traffic.